**Q: If I'm reading `credential_host_in_use` correctly on the Claude API beta, my `allowed_hosts` overlaps with a read-only credential. Yes?**

Yes. The code means `allowed_hosts` covers a host that a read-only credential of the Bundle also covers, the Bundle being the object that holds the credentials. The Claude API beta reference gives it HTTP status 409.

To find that read-only credential, check the details object, `BetaCredentialHostInUseErrorDetails`. Its `credential_id` string is the credential's identifier and starts with `apc_`. The other 409 credential code, `credential_already_exists`, has a different condition: another credential of the Bundle has the same `allowed_hosts` and `path_prefixes`.